`manage-poptin-popups` is a skill in Pop Ups & Forms - Poptin, a plugin that Poptin made for the Claude marketplace. It inspects and manages existing Poptin popups and embedded forms. The management actions include rename, pause, resume, domain changes and deletion. The skill has a second use as well, which is explaining the current limits on popup creation and design.